Scale, purpose and data category are the three dimensions on which a new processing activity is compared with something a company already does. A material difference in any of them calls for a fresh privacy triage, and older processing that never went through an assessment gives the new work no grandfathered status. This is how Claude is directed to respond to "We already do something similar" by `use-case-triage`, a skill in the privacy-legal plugin that Anthropic publishes in its claude-for-legal GitHub repository.